Retail communications tied to broker-dealer activity must avoid claims that are exaggerated, unwarranted or misleading and must be fair and balanced, and certain categories need principal approval and filing. Dual registrants (firms registered as both investment adviser and broker-dealer) are included. The SEC compliance checklist in Anthropic's Claude for Financial Advisors plugin, which reflects the rules as of July 2026, attributes these requirements to FINRA Rule 2210.